An IT coordinator at an architecture firm on a Team plan has a mix of newer and older Macs. Before telling staff to install a desktop app for Claude Duet, he wants to know which machines will run it.

Claude Duet for Mac has three requirements:

- A Mac with Apple silicon and macOS 26.5 or later
- A supported plan: Pro, Max, Ultra, or Team, or Enterprise in the private beta
- A country where Claude Duet is available

On Team and Enterprise plans, Claude Duet must also be on for the organization, so the coordinator confirms that before anyone installs. Staff whose Macs lack Apple silicon or run an earlier macOS version still have access, because on other Macs Claude Duet is used at claude.ai/duet.